An HTTP 400 from `POST /v1/organizations/plugin_marketplaces/validate_archive`, the Plugins API call that validates an uploaded marketplace `.zip`, has more than one possible source. An archive part without a filename, a second archive part or any other form field each produces a 400. Validate Plugin Marketplace Archive also pairs status 400 with one named code, found in `error.details.error_code`: `unsupported_charset`. Access is limited to Claude Enterprise; organizations on Claude Platform (Claude Console) or with HIPAA readiness enabled cannot call it.